A developer working on a podcast summarizer built on Claude Platform has drafted a nightly job. It would scan her Amazon S3 bucket and purge the encrypted request records that have aged out.

She can drop the job. Her bucket is customer-owned storage for Enterprise Frontier Safeguards (EFS), a beta offering, and the records are Sealed Safety Data: prompts, responses, and model reasoning encrypted in Anthropic's format. On Claude Platform with an Amazon S3 bucket, Anthropic handles the deletion, and the customer sets up no cleanup.

The trigger is the object's whole contents. Anthropic deletes an object once everything in it is past the retention period, which is up to 28 days after the request is sent. Old versions and some objects stay longer. Google Cloud Storage buckets work differently: there, the bucket's own lifecycle rules delete Sealed Safety Data.